**Why a Zoom Video SDK Session Fails to Join**

The Zoom plugin is a partner-built Claude plugin kept in the anthropics/knowledge-work-plugins repository on GitHub. It is meant for planning, building and debugging Zoom integrations. Inside its video-sdk skill sits a troubleshooting reference that pairs common Zoom Video SDK problems with possible causes and solutions, and it covers all platforms.

The first group of problems in that reference concerns failed attempts to join a session. Three error messages appear, and each points to a different input.

An "Invalid signature" error points to the JWT (JSON Web Token). The possible cause is that the JWT is malformed or has expired, and the recommended solution is to regenerate the signature server-side.

A "Session not found" error points to the topic. The reference names a topic mismatch as the possible cause and tells developers to verify that the topic matches exactly.

An "Auth failed" error points to the application's credentials. Invalid SDK credentials are the possible cause, so the step to take is checking the SDK Key and Secret.

All three are labeled possible causes, which makes them the first things to examine and leaves room for other explanations.

A note accompanies these join errors: "Error code 0 often means success - check the SDK enum values." A developer who sees 0 in a result should look up what that value stands for in the SDK's enumerations before treating the join as a failure, since the word "often" means the reading has to be confirmed.